A rewind that looked successful while leaving some files unrestored was how older Claude Code builds behaved. When a file's backup was missing, the `/rewind` code restore passed over that file without any notice, so no `No files were restored` error told you that something had gone wrong. That silent skipping describes Claude Code releases earlier than v2.1.260.